**Showing stored credentials without exposing secrets**

A property-management company's maintenance agent uses several stored logins. Support staff need to see which ones are set up, so the developer keeps a spreadsheet by hand, worried that direct access would reveal the secret values.

Claude Models on Google Cloud (Anthropic managed) makes the spreadsheet unnecessary. Credentials are kept in vaults, and the Google Cloud IAM permission `vaults.get` authorizes listing a vault's credentials:

```
GET /v1/vaults/{vault_id}/credentials
```

The read-only role `roles/claude.viewer` includes `vaults.get`, so granting it on the Google Cloud project lets staff see the list. The service never returns a credential's secret fields, so those values are absent from the response. Staff with Viewer also can't change or delete a credential, since that takes `vaults.update`, held by `roles/claude.user` and `roles/claude.admin`.